Engineers at a podcast network want a chat bot with five commands for their Claude add-ons: `list`, `add`, `show`, `switch` and `remove`. The bot's author needs one web call behind each command.

The Plugins API, for Claude Enterprise organizations only, offers exactly these five operations on two paths:

| Command | Request |
| --- | --- |
| `list` | `GET /v1/organizations/plugins` |
| `add` | `POST /v1/organizations/plugins` |
| `show` | `GET /v1/organizations/plugins/{plugin_id}` |
| `switch` | `POST /v1/organizations/plugins/{plugin_id}` |
| `remove` | `DELETE /v1/organizations/plugins/{plugin_id}` |

The two `POST` calls do different jobs. On the collection path, `POST` uploads a new plugin. On a single plugin's path, it chooses the version members are served, which covers both rolling back and promoting. The bot's Enterprise Admin API key uses `read:plugins` for the `GET` calls and `write:plugins` for the `POST` and `DELETE` calls.